**Code review: trimming history by hand in a Claude agent**

*The change:* a Python agent on `claude-opus-5-6` deletes old tool results and old `thinking` blocks from its own `messages` list before each Claude API call.

*Comment 1, on the deletion.* Please move this work to server-side context editing, a beta feature offered on all supported Claude models. Modifying earlier turns in the client can invalidate the thinking blocks in all later assistant turns. On models with preserved thinking, server-side context management never does that.

*Comment 2, on local state.* With context editing, the API trims the prompt before Claude receives it. Our `messages` list can remain full and unmodified, and we need no code to mirror the edited context.

*Comment 3, on tool results.* The smallest replacement gives only the strategy type and accepts defaults for the rest:

```python
betas=["context-management-2025-06-27"],
context_management={"edits": [{"type": "clear_tool_uses_20250919"}]},
```

*Comment 4, on thinking.* Our conversations carry thinking blocks from earlier turns, which is the case thinking block clearing is meant for: it manages both context and prompt caching there. On its own, it looks like this:

```python
response = client.beta.messages.create(
    model="claude-opus-5-6",
    max_tokens=16000,
    messages=messages,
    betas=["context-management-2025-06-27"],
    context_management={
        "edits": [
            {
                "type": "clear_thinking_20251015",
                "keep": {"type": "thinking_turns", "value": 2},
            }
        ]
    },
)
```

If we use both strategies in one request, `clear_thinking_20251015` must come first in the `edits` array.